**Q: The Sandstone connector handles requests, tasks, comments and more, so presumably it ships a separate tool for each record type?**

It doesn't. Sandstone's Claude marketplace listing shows three tools for the connector: `execute`, `introspect` and `search`. None of them is named after a record type. The connector, which links Claude to Sandstone's system for legal departments, works through the Sandstone API using GraphQL. With it, Claude can look up requests, tasks, documents, companies, people and teams, and it can create and update requests, tasks and comments if the user allows that when connecting. Technical documentation for the connector is at https://docs.sandstone.com/mcp.